`usage.iterations` and `stop_details` together explain why a response is still a refusal after server-side fallback, the Claude API beta that retries refused requests on another model. Look first for a `fallback_message` entry, the most likely cause: a fallback model ran and declined as well, so the request should be rephrased. Next check `recommended_model`. A model named there was rate limited or overloaded; send the request directly to it or raise its rate limits.